After a colleague's edit broke Claude Desktop for several staff members, Greta hopes to copy last week's setup out of a log and paste it back in.

The Compliance API will show her what moved, but it cannot serve as a backup. The `claude_desktop_deployment_configuration_updated` activity, returned by `GET /v1/compliance/activities`, is logged when an administrator creates or replaces the organization's Claude Desktop deployment configuration, and it does not include the configuration content.

It records the resulting `provider`, `status` and `version`. It lists changed endpoint settings in `endpoint_changes`, with the host names they pointed at before and after. It names changed settings that run or read something on members' machines in `local_execution_settings_changed`. It names changed non-URL provider, project, account or client settings in `identity_settings_changed`. Greta can use these lists to find which settings to inspect, and she needs another copy of the old content to restore it.